**Q: When Claude's output gets cut off for length, that's always my `max_tokens` setting, right?**

Not always. The Claude Messages API distinguishes two limits in the response's `stop_reason` field. The value `"max_tokens"` means the response reached either the `max_tokens` limit set in your request or the model's maximum. The value `"model_context_window_exceeded"` means the model reached its context window limit, which is a separate condition.

So even `"max_tokens"` has two possible sources: your own setting or the model's ceiling. Different models have different maximum values for the `max_tokens` parameter. Check which `stop_reason` came back before deciding what to adjust.